Members of a gardening club found the website's controls too small, so a volunteer developer enlarged them all. For the "Sign in with Claude" button, the volunteer edited the number in the `font` line, saw nothing change, and started adjusting padding and logo dimensions one by one.

The Claude button for Claude Platform OAuth (a beta that can change and might not suit production use) has a single size control: the `font-size` line in its CSS, `0.875rem` by default. Change only that line, not the size inside the `font` line. The scalable sizes are written as `calc(Nem / 14)`, where N is the size in pixels when the text is 14 pixels, so they follow the text.

```css
min-height: calc(40em / 14);
font-size: 1.3125rem; /* was 0.875rem */
```

With a 16-pixel root font size, `1.3125rem` is 21 pixels, which gives a 60-pixel height. The border and focus outline don't scale.